# Runbook: rotating the Claude apps gateway's OIDC client certificate

This runbook applies to a Claude apps gateway that uses `oidc.token_endpoint_auth_method: private_key_jwt` (Claude Code v2.1.284 or later on the gateway server).

**Why order matters.** In this mode the gateway sends no secret. Whenever a developer signs in or a session is refreshed, it presents a short-lived RS256 JWT, signed with the certificate's private key, to the token endpoint of the identity provider (IdP). The JWT names the certificate with `x5t` and `x5t#S256` thumbprint headers, not a `kid`, and the IdP has to find the registered certificate by that thumbprint. No token request should present a certificate that the IdP lacks.

**When.** Rotate before the expiry date. A gateway with an expired or not-yet-valid certificate still starts, but it warns in the log that sign-ins and refreshes will fail until the certificate is replaced.

**Prepare.** Generate a new key with a one-year self-signed certificate:

```bash
openssl req -x509 -newkey rsa:2048 -nodes -keyout idp-client.key -out idp-client.crt -days 365 -subj "/CN=claude-gateway"
```

**Steps.**

1. Upload the new certificate, and not the private key, to the gateway's app registration. Keep the old certificate registered beside it.
2. Replace the key and certificate files that `gateway.yaml` loads, then restart. The gateway reads them once at boot, so swapping files changes nothing until a restart. A rolling restart works for several replicas, since the IdP holds both certificates.
3. Once every replica has restarted, remove the old certificate from the IdP.

**Verify.** The boot log's `oidc: client authentication private_key_jwt` line shows the subject, SHA-1 thumbprint and expiry. Compare the thumbprint with the IdP's value for the new certificate, and ask one developer to sign in.